Olga Pirog of IG Group said the company reached full return on investment (ROI) on Claude within the first three months. She named three contributors: productivity improvements, speed-to-market gains and agency cost reductions. In Anthropic's case study she added that productivity increased by 100% in some use cases, a result she described as "beyond my wildest expectations."